**Security posture check, Compliance API: attestation in the response, nothing in our SIEM. Alert immediately?**

Wait first. An attestation with no stored activity, or only activities older than `attested_at`, is row 10 of the daily check's decision table. Row 11 is handled the same way: `status` is `failed`, `current_value` is `null`, and your newest stored activity is absent or has a value other than `control_failed`. For both rows, read the Activity Feed again. Store a placeholder (a record standing in for what one source lacks) and flag it only if nothing arrives within 15 days, which is the reach of the daily re-read of the feed. Your first run for an organization is the exception: store the placeholder at once, with no review.